**Q: I've written credit memos for years and they take days. How much time do the Moody's agents supposedly save, and what data are they working from?**

Anthropic's guide "Claude for the financial industry" says Moody's credit analysis and compliance agents have already cut credit memo preparation time from 40 hours to 2 minutes. The agents are powered by Moody's connected intelligence, which consists of 600M+ entities, 2 billion ownership links and cross-domain risk data. These are the same agents that Moody's is bringing directly into Claude's environment through an MCP application that, according to the guide, it is building.